Malik repaired a broken OpenTelemetry collector at his education company and turned the flow of Claude spans back on. The response still shows yesterday's error, and he worries that the restart failed.

That leftover error is expected. The collector is registered in the Claude API as a telemetry destination, and the beta Update a Telemetry Destination endpoint (`POST /v1/organizations/telemetry_destinations/{destination_id}`) starts deliveries again when it receives this body:

```json
{"state": {"type": "enabled"}}
```

Enabling doesn't reset `delivery_health`, the object whose `traces` part holds `last_error`, `last_error_at` and `last_success_at`. An old `last_error` can therefore remain after the destination is enabled. Malik can check `state` in the response to confirm that its `type` is `enabled`, and read `last_error_at` to see when the error happened. Spans produced while the destination was disabled aren't delivered later.